An airport shuttle service takes reservations by chat, and its seat counter expects `passengers` to be an integer. One reservation fails with a runtime error because the value came in as text.

This is the known risk of a tool defined without strict mode. A Claude model such as claude-opus-5-6 might then supply an incompatible type or leave out a required field, and either one breaks the function. For an integer `passengers` parameter, the non-strict value might be `"two"` or `"2"`.

Strict tool use in the Claude API fixes this. The developer adds `"strict": true` at the top level of the reservation tool's definition, beside `name`, `description` and `input_schema`. The response then contains `passengers: 2`. The guarantee of type-safe parameters applies when the stop reason is `tool_use`.